The reddit-ads-budget-pacing skill ships with Reddit Ads Optimizer – Automations.app, a plugin listed in the Claude marketplace on claude.com. The listing describes it this way: "Review Reddit Ads delivery and marginal efficiency without changing spend." Delivery and marginal efficiency are the two subjects of the review, and the skill leaves spend as it is, consistent with the plugin's nine skills being read-only.